# Launch runbook: a QA agent that gains browser access on demand

This runbook covers a Claude API agent that starts by reading bug reports and may later need the browser use tool, the computer use tool or a custom tool written at run time. Tool changes use the beta `inline-tools-2026-09-15`, in which a change is an appended `role: "system"` message.

**Step 1: sort the tools.** Anything known when the conversation opens is declared in `tools` with `defer_loading: true` and shown later by reference. Anything new or changed afterward is defined by value, in a `tool_addition` block that holds the full definition. Browser use and computer use fall in the first group by necessity: for the duration of the beta they cannot be defined in a message, so declare them in `tools` and add them by reference.

**Step 2: count the non-deferred tools.** At least one must remain in `tools`, and a tool search tool is enough. With every tool deferred, the opening request returns a 400. The exception needs both this beta's header and a `tool_addition` block in `messages`, and it has a price: one full cache miss on the first tool defined by value.

**Step 3: set the header.** Send `inline-tools-2026-09-15`. It covers the by-reference additions from step 1 too, so `mid-conversation-tool-changes-2026-07-01` can be left off.

**Step 4: gate the timing.** Both betas share their placement rules. Before appending a tool change, look at the last message. If it is a paused assistant turn, hold the change, since it cannot come directly after one.